**Q: I was about to scrape a docs table so our setup script can learn the newest `ant` release. Please tell me there's something less fragile.**

Skip the scraping. Anthropic makes the latest versions available as a JSON file at `https://platform.claude.com/docs/sdk-versions.json`, and your script can fetch it directly:

```bash
curl https://platform.claude.com/docs/sdk-versions.json
```

The file covers the `ant` CLI, Anthropic's command-line tool for the Claude API, along with the client SDKs for Python, TypeScript, C#, Go, Java, PHP, Ruby, and Rust (beta). A script that starts out checking only the CLI version can therefore use the same URL later to look up the latest version of any of those SDKs.